# Glossary: terms for locating things in browser use

These terms belong to the browser use tool (`browser_toolset_20260801`) on the Claude API. It is a client toolset: Claude issues the calls, and your application runs them in its own browser.

**Member tool.** One action in the toolset, such as `left_click`, `read_page` or `zoom`.

**Executor.** The part of your application that carries out member calls and returns the results.

**`target`.** The object with which a location-based member says where to act. It comes in two shapes, and the member tool tables use the word `Target` for a parameter that accepts both.

**`CoordinateTarget`.** A `target` whose `type` is `"coordinate"`, with integer `x` and `y` fields.

**`RefTarget`.** A `target` whose `type` is `"ref"`, for example `{"type": "ref", "ref": "ref_2"}`.

**Element reference.** The bracketed tag that `read_page` and `find` put on every element they output, as in `button "Search" [ref_4]`. It comes back to the executor as the target of a click, `hover`, `scroll_to`, `form_input` or `file_upload` call. It can also arrive as the `ref` parameter of `read_page`, which asks for that element's subtree alone.

**Viewport pixels.** The unit of `x` and `y`, defined by the pixel space of a full-viewport `screenshot`. The origin is the top-left corner of the rendered page, and no desktop or window frame is counted. A `zoom` call does not alter this frame: its `region`, and coordinates issued after the zoomed image, are still full-viewport pixels.

**Tab-management member.** One of `new_tab`, `switch_tab`, `close_tab` and `list_tabs`.

**`browser_state` block.** A result content block that reports tab information such as a tab's URL. A successful tab-management result is exactly one such block, without text or image. Any other member's result may include one next to its text or image.